Back from a long leave in December 2026, Ingrid tries to open the vulnerability scan results she bookmarked earlier that year so she can export them for a sprint review. The old view won't open, and one project she had archived is nowhere in the current list.

Ingrid was using the earlier version of Claude Security, the codebase scanner in beta for Claude Enterprise plans. That version was retired on November 23, 2026. It no longer runs scans, and it can't be opened or have findings exported from it.

Most projects were moved automatically to the new experience: their findings were copied to a new project, and the original was archived. She should look for her results there. Some projects weren't moved, including ones users had archived, like hers. To get those findings, she must contact her account team or Support by January 12, 2027.